A release checklist for a golf course's tee-time agent ends with a smoke test, and the test goes red every time:

```bash
curl https://<proxy>:8080
```

The output reads `wrong version number`, and the team lead is ready to roll the deployment back.

A rollback isn't warranted by this result. The target is the proxy of an MCP tunnel, a research preview feature on Claude Platform, and the error is expected from it. The listener on that port speaks plaintext WebSocket, and TLS takes place inside the WebSocket stream, so a direct HTTPS request fails even when the proxy is healthy. The checklist should drop the `curl` step and verify the tunnel through a Managed Agent or the Messages API instead.